A promptable offering, in the rules for Enterprise Frontier Safeguards (EFS, in beta), is a Claude-based product where people outside the company prompt the model and get open-ended responses. The EFS application always covers the company's internal use, and this term decides the rest. A promptable offering is not covered. A product for outside people that isn't one is covered, and the company sets up EFS with one user profile for the whole application.